Accelerating profitable revenue growth, step-changing customer experience and taking real cost out of operations are the three uses of AI that Mark Greatrex requested as president of Cox Communications. Of these, he identified profitable revenue growth as the number one priority for Cox. He made the request when the company created its Center of Excellence for AI in 2024, a group led by Head of AI Eric Pace.